**`$.tool.call` and `$.mcp.call` in Claude Code mods**

`$.tool.call` and `$.mcp.call` are examples of the tool calls that a Claude Code mod, a plugin running code inside Claude Code, makes on its own. Such calls can skip four checks: permission rules, permission prompts, a hook's `ask`, and the auto mode classifier. An administrator who needs to limit a user's mod should keep it from loading or handle its calls in a policy mod.